**In what ways could I end up deploying an unverified Claude Enterprise MCP tunnel chart without noticing?**

Two mistakes leave the chart reference unpinned, and in both you get whichever chart the registry serves.

With Helm, the reference is `tunnel:<chart-version>@<chart-digest>`, and an empty digest triggers the problem. Any script that supplies the digest has to stop when the value is empty.

With Argo CD 3.1 or later, the cause is a version in `targetRevision`. That field must hold the digest of the chart that you verified:

```yaml
source:
  repoURL: oci://us-docker.pkg.dev/anthropic-public-registry/charts/tunnel
  path: .
  targetRevision: <chart-digest>
```